**`anthropic.session.turn.stop_reason`**

`anthropic.session.turn.stop_reason` is a string attribute on the `anthropic.session.turn` OpenTelemetry span, which the Claude API emits for each turn of a Managed Agents session. It says why the turn ended by copying the `stop_reason.type` of the `session.thread_status_idle` event; `requires_action` is one example value. When the thread did not go idle, the attribute is absent. Failed turns are described by a different attribute, `error.type`, which takes the `error.type` of the `session.error` event that ended the turn.